A streamed Claude API reply reaches a Go program as a series of events, and storing that reply afterwards is easier with one message value. The Anthropic Go SDK builds it step by step. Declare `message := anthropic.Message{}` above the loop over a stream from `client.Messages.NewStreaming`, then feed in every event and handle any error that comes back:

```go
for stream.Next() {
	if err := message.Accumulate(stream.Current()); err != nil {
		panic(err)
	}
}
```

The method that does the folding is `Accumulate`.